# Quick lookup by goal: toolset settings and environment calls (Claude Managed Agents, Java)

This card maps common setup goals to calls in the Anthropic Java SDK. Managed Agents operations are in the beta namespace, `client.beta()`.

## Shaping the agent toolset

The agent toolset is built with `BetaManagedAgentsAgentToolset20260401Params` and passed to `.addTool(...)` on `AgentCreateParams.builder()`.

**Goal: make the auto policy the toolset's default permission policy.** Wrap a `BetaManagedAgentsAutoPolicy` in a `BetaManagedAgentsAgentToolsetDefaultConfigParams` and hand it to `.defaultConfig(...)`.

**Goal: turn off the two web tools.** Call `.addConfig(...)` once per tool, passing that tool's config class with `enabled(false)`. Web fetch and web search are separate tools, so two calls are needed. Set either to true only when the job as described needs the web; a general-purpose or open-ended job keeps them off.

Both goals together:

```java
.addTool(BetaManagedAgentsAgentToolset20260401Params.builder()
    .defaultConfig(BetaManagedAgentsAgentToolsetDefaultConfigParams.builder()
        .permissionPolicy(BetaManagedAgentsAutoPolicy.builder().build())
        .build())
    .addConfig(BetaManagedAgentsWebFetchToolConfigParams.builder().enabled(false).build())
    .addConfig(BetaManagedAgentsWebSearchToolConfigParams.builder().enabled(false).build())
    .build())
```

## Looking after environments

An environment is the object that a session points to with `.environmentId(...)`. Its management calls all start from `client.beta().environments()`.

| Goal | Call | Condition or effect |
|---|---|---|
| See the environments | `list()` | Takes no arguments |
| Fetch one | `retrieve(environment.id())` | Takes the environment ID |
| Freeze one | `archive(environment.id())` | Becomes read-only; existing sessions continue |
| Remove one | `delete(environment.id())` | Only if no sessions reference it |

Three of the four methods need the environment ID, a string that begins with `env_`, and `list()` alone is called bare.